**Which MongoDB servers can run hybrid search for the fraud-review agent**

Any current MongoDB Atlas cluster, even the free M0 tier, could run the hybrid search in the Claude Cookbook's fraud-review example for Claude Managed Agents when it was published on June 22, 2026, because all of them ran version 8.0 or later. A self-hosted server older than 8.0 cannot. The reason is the stage used to fuse vector and full-text results, `$rankFusion`, which needs 8.0+. If `MONGO_URI` names an older server, this Python assertion fails loudly:

```python
version = server_version(coll)
assert supports_rank_fusion(version), (
    f"MongoDB {version} predates $rankFusion (needs 8.0+). Use an Atlas cluster (any tier) or a "
    f"self-hosted MongoDB 8.0+."
)
```